A furniture maker's exit checklist for engineers covers the badge, the laptop and the company accounts. The engineer leaving on Friday wrote the scripts that manage the firm's Claude Enterprise members, and the secret for those scripts has passed through her notes and terminal history.

The checklist needs one more item: replace the Admin API keys that she created. These keys belong to the organization, so they stay active after she is removed, and anyone with a copy of a secret can still use it. The replacement has three steps, in this order:

1. Create replacement keys.
2. Switch every integration to the new keys.
3. Delete the old keys.

Deletion is done in the **Keys** section of the API settings page in claude.ai (https://claude.ai/admin-settings/api-access) or on the API keys page of admin.claude.com (https://admin.claude.com/api-keys).